**Get External Storage response (Claude API, beta)**

A successful call to Get External Storage returns HTTP 200 with a `BetaExternalStorage` object, which describes a bucket in the organization's own cloud account. Anthropic's example response has nine top-level fields: `id`, `created_at`, `display_name`, `provider_config`, `setup_template_version`, `status`, `type`, `updated_at` and `user_profile_id`. The `type` value is `"external_storage"`.

```json
{
  "id": "estrg_01SDCCSbTxrXDpWc1phhtcfK",
  "created_at": "2024-10-30T23:58:27.427722Z",
  "display_name": "display_name",
  "provider_config": {
    "account_id": "111122223333",
    "bucket_name": "acme-safety-retention",
    "region": "us-east-1",
    "type": "aws"
  },
  "setup_template_version": "2",
  "status": {
    "type": "pending_configuration"
  },
  "type": "external_storage",
  "updated_at": "2024-10-30T23:58:27.427722Z",
  "user_profile_id": "uprof_01SDCCSbTxrXDpWc1phhtcfK"
}
```